**I marked a tool call `completed`, then my worker emitted one more batch of output. Can I still send it?**

No, drop it. On the Claude API, the `status` field of a `tool_result` block has three possible values, and `running` is the single one under which the call accepts more results. Both of the others close the call: `completed` says that it has ended, and `failed` says that it has ended with an error. After a final result, send nothing more for that `tool_use_id`.

If your worker can still produce output, use `"status": "running"` on each result until the last one. Two results for the same call also need a response from Claude between them, and only calls to custom tools that the request defines can run this way.